**Q: `zoomCampaignSdk` is undefined on my page. Why?**

A: The likely cause is timing. The Contact Center web troubleshooting guide in the Zoom plugin, a partner-built Claude plugin in Anthropic's knowledge-work-plugins repository on GitHub, attributes this symptom to calls that happen before the readiness event. In a Zoom Contact Center web integration, that event is named `zoomCampaignSdk:ready`. The fix the guide gives is to wait for `zoomCampaignSdk:ready` before calling any SDK methods. Check where your first SDK call sits in the page's startup code. If it runs without waiting for that event, move it so that it runs only after `zoomCampaignSdk:ready` has fired.